**Q: Which skills come preloaded in Claude for Excel?**

Anthropic shipped a starter set of skills, meaning saved workflows that run as a one-click action, aimed at the workflows it says come up most often in financial analysis. For Claude for Excel, the starter skills cover four areas:

- Auditing a model for formula errors and balance-sheet integrity
- Building and populating LBO (leveraged buyout), DCF (discounted cash flow), and 3-statement model templates
- Running comparable company analyses
- Cleaning messy spreadsheet data, whether in a range, the active sheet, or a whole file

The set was announced in Anthropic's article "Advancing Claude for Excel and PowerPoint."